**Why prompt additions should be tested one by one**

A first attempt at a prompt seldom works perfectly, and extra length or complexity does not always improve it. The practical response is to begin with a simple version, add more only when there is a need, and check whether each new piece makes the results better. Anthropic makes these claims and recommends this approach in its November 10, 2025 guide titled "Best practices for prompt engineering for 2026."